**Resume setup** is the control that opens the organization setup wizard in Claude for Government. It sits in a banner in the organization admin portal that reads **A few steps remain before your team can use Claude**. That banner appears until the organization's setup is complete, so an organization owner with unfinished setup can click **Resume setup** there to get into the wizard.